**`intent.md` as the monitoring agent's output**

`intent.md` is the file in which the Claude monitoring agent writes its diagnosis in the Stage 6 loop of Claude Academy's AI-native SDLC playbook. It follows the Stage 1: Plan format, the same one a person would use. The file covers the anomaly and its evidence, a proposed outcome, the affected systems and any open questions. From there, the finding goes through the pipeline like any other piece of work.